A set of 2000 highly variable genes, chosen with batch considered, is what remains of a single-cell dataset before scVI is trained in the bio-research plugin's `scrna_integration.md` workflow (part of its scvi-tools skill). The cut is made with `adata = adata[:, adata.var["highly_variable"]].copy()`. The `highly_variable` column used there follows from an earlier scanpy call that names the batch column, the counts layer and the `seurat_v3` flavor, and that call is `sc.pp.highly_variable_genes`:

```python
sc.pp.highly_variable_genes(adata, n_top_genes=2000, flavor="seurat_v3", batch_key="batch", layer="counts")
```